A portfolio manager once found that the sales figure on one worksheet of a forecast disagreed with the sales figure on another. He now asks what catches that kind of mismatch before a workbook reaches his desk.

In anthropics/financial-services, Anthropic's GitHub repository, Task 2 (Financial Modeling) of the initiating-coverage skill ends its workflow with Step 9, a 10-item Quality Check. Item 9 addresses his worry directly: Claude is told to test that revenue totals tie across all tabs. The other items in the second half of the checklist cover related faults. Item 6 verifies that there are no circular references, which Excel will flag. Item 7 looks for hardcoded numbers in projections. Item 8 verifies that all cross-sheet links work. Item 10 reviews formatting and presentation. The stated purpose of the whole checklist is to verify model integrity.